**Q: Hitting rate limits while generating lots of documents with Claude Skills. Options?**

The October 2025 Claude Cookbook notebook "Introduction to Claude Skills", which covers the Skills beta on the Claude API with the Python SDK, suggests three approaches. Implement exponential backoff for retries, meaning that your code waits progressively longer after each failed attempt before trying again. Use batch processing when you have multiple files to create. If you need higher limits, consider upgrading your API tier. The first two are changes to how your code sends requests, while the third raises the limits themselves.